The Android versioning reference in the partner-built Zoom plugin for Claude attaches a check to every upgrade of the Zoom Video SDK for Android. Two things are to be revalidated each time: the ProGuard/R8 rules and the permissions. The advice is listed among the reference's compatibility notes and applies whenever the SDK is upgraded.